Getting an access token from Google is Claude Tag's job when a Bundle holds a Google Cloud service account key: it fetches the token and adds it to Claude's request. An administrator can leave Google's token host out of `allowed_hosts` and list the Google API hosts that Claude calls, such as `storage.googleapis.com`. In the Claude Tag API (beta, Claude Enterprise organizations only), the credential type that works this way is `gcp_service_account_key`.